Few engineering teams can spare enough reviewer time, or have enough security expertise, to spot a sophisticated vulnerability in each change that reaches their code. A Claude Enterprise organization facing that gap can have its repositories monitored continuously, with every discovered issue followed until it is resolved and a targeted patch proposed for a human to review and apply. The capability that does this inside Claude.ai is called Claude Security, and it is in beta, offered to Enterprise accounts.